Vertiso Memory, a memory plugin in the Claude marketplace, works with any OAuth-capable MCP client, meaning any client that speaks the MCP protocol and supports OAuth sign-in. According to its listing, the user connects by adding the server URL. Client registration and sign-in then happen in the browser, and there is no API key to paste.